`execution_identity` is required by Amazon Bedrock when a Claude Managed Agents agent is created (beta). Java and PHP write it `executionIdentity`; C# and Go write it `ExecutionIdentity`. The IAM role that it names is the one the agent's sessions run as, unless a session names another role. One more exception concerns subagents: inside a coordinator's session they run as that session's role, not as the role set on their own agent.